An engineering manager wants her team's automated assistant in Atlassian Rovo to fetch monitoring information by talking to another system directly, rather than through a developer's editor. Searching the Claude marketplace, she finds the Dynatrace MCP Server, only to see that it is deprecated and no longer maintained.

Her setup is what the listing calls an agent-to-agent use case, and it names Atlassian Rovo and GitHub Coding Agent as examples. For these, the listing says to use the Dynatrace Remote MCP Server, described at https://www.dynatrace.com/hub/detail/dynatrace-mcp-server/.

The similar names are easy to confuse: the deprecated package is the Dynatrace MCP Server, while the recommended one has "Remote" in its name. The listing's other recommendation, Dynatrace-for-AI + dtctl, is meant for local development in tools such as VS Code or Cursor.